While studying for the bar after work, Marcus notices that many practice explanations include a note saying a claim should be checked. He wants to know whether those statements are wrong or merely unconfirmed.

He is using the law-student plugin from Anthropic's claude-for-legal repository, and the note is its marker `[VERIFY: claim — check source]`. The marker means the skill states the point as likely correct, but Marcus should confirm it before relying on it. He can check it against his outline, his casebook, his prep course or the primary source. Seeing the marker often is expected, since the plugin uses it liberally in five skills: bar-prep-questions, case-brief, flashcards, legal-writing and irac-practice. A bar question set from `/law-student:bar-prep-questions` may therefore carry many of these tags, each marking a statement for Marcus to confirm.